Kenji turned off Claude Code's automatic scripts in his user settings, and they stopped in most of his repositories. In his team's main repository, though, the linter script still runs after every edit.

The scripts are hooks, and the setting he used is `"disableAllHooks": true`. Claude Code doesn't treat any single `true` as final. It reads the value that is left after settings precedence applies. If the project's `.claude/settings.json` contains the following, it overrides the `true` in his user settings:

```json
{
  "disableAllHooks": false
}
```

That file is the place for Kenji to look. If he wants hooks off for one run regardless of the project's value, he can pass `--settings '{"disableAllHooks": true}'`, which takes precedence over project and local settings. Hooks configured by an administrator through managed policy settings are separate: only `disableAllHooks` at the managed settings level disables them.